**`AgentMessageText(event.EventID)` (Anthropic Go SDK, beta)**

`AgentMessageText` reads from an `anthropic.BetaManagedAgentsEventAccumulator` and gives the text of an agent message received so far. It is used when an `event_delta` arrives on a Claude Managed Agents stream, and its argument is that delta's `EventID` field. The stream must have been opened with `EventDeltas: []anthropic.BetaManagedAgentsDeltaType{"agent.message"}`, and the accumulator is fed every event through `acc.Accumulate(event)`.

```go
acc.Accumulate(event)

// when the event is an event_delta:
fmt.Println(acc.AgentMessageText(event.EventID))
```